**Q: A request for a new customer went through our EFS workspace with no `storage_not_approved` error. That proves Anthropic approved their user profile, correct?**

It doesn't. In a Claude Platform workspace with Enterprise Frontier Safeguards (EFS) on, Anthropic can refuse requests with approval errors such as `storage_not_approved`, but some requests from unapproved user profiles might not be refused. A successful response therefore leaves the approval question open, and these errors aren't a way to find unapproved profiles.

The request that got through isn't outside EFS either. EFS still applies to it, and the workspace's bucket holds its safety data.

To learn where the customer stands, retrieve their user profile and read the EFS status in `programs.efs`. Leave out any beta whose name starts with `user-profiles-`, because some of those betas omit `programs`.